**Q: For an argument-writing lesson, my understanding is that the below-level group still writes an argument. Is that so?**

Yes. For writing lessons, the English language arts (ELA) reference of Anthropic's `k12-lesson-differentiation` skill tells Claude to keep the same prompt and the same writing purpose across all tiers. Only the structural support varies, through frames, organizers and models. The writing purpose must not be reduced, and the reference uses your case as its example: an argument should not be converted to a summary for below-level students. Those students answer the same argument prompt as their classmates, with supports such as a frame or an organizer.